David Boyle, founder of Audience Strategies, said of the "State of Electronic Music" report: "The 2025 project wouldn't have been completed without Claude, given our late start and compressed timeline." He also pointed to what the team could do after publication. According to Boyle, it now has the capacity to engage with policymakers, speak at industry events, and work directly with stakeholders to implement recommendations.